**My resume failed at startup. Is the conversation gone?**

*I tried to resume a session with the TypeScript Agent SDK and got `session_held_by_background`. I assumed that means it was lost.*

It doesn't mean that. `session_held_by_background` says the conversation you asked to resume or continue is running as a background session, and that is why Claude Code refused to start.

The value for a conversation that couldn't be found is `resume_target_not_found`. It means Claude Code found no conversation to load for the session ID to resume, and it requires Agent SDK v0.3.334 or later.

Both are values of `startup_failure_reason`, a field on the `error_during_execution` result that Claude Code writes before exiting on a known startup failure. The field itself requires Agent SDK v0.3.274 or later.